**How to reproduce a size-dependent layout bug with Claude Code computer use**

Some visual bugs show only at certain window sizes. Computer use in the Claude Code CLI lets Claude resize the window and look at the result itself.

**Before you start.** Use an interactive session on macOS 14 or later, with `computer-use` enabled in `/mcp`. You need a Pro, Max or Ultra plan, or the public beta on Team or Enterprise, which requires Claude Code v2.1.336 or later and an Owner turning the feature on.

1. **Describe the bug and the method.**

   ```text
   The settings modal clips its footer on narrow windows. Resize the app
   window down until you can reproduce it, screenshot the clipped state,
   then check the CSS for the modal container.
   ```

2. **Approve the app.** Choose **Allow for this session** when the terminal prompt lists the apps Claude wants to control.

3. **Answer a full control request if one comes.** On macOS 15 or later with Claude Code v2.1.340 or later, Claude works in the background. If it needs the entire screen, it asks first, except when your earlier approval still applies. To skip that question in future, run `/config` and set **How Claude uses the apps you allow** to **Full control**.

4. **Let Claude investigate.** It resizes the window, captures the broken state in a screenshot and reads the relevant stylesheets.

5. **Enlarge anything unreadable.** Large screenshots are downscaled by Claude Code before they reach the model. When the modal's text or buttons end up too small for Claude to read, increase their size in the app.